Searching a multi-language codebase for calls that still use the beta side of the Claude Skills API takes more than one pattern, because each SDK follows its language's conventions. A PHP project reaches the beta namespace through `$client->beta->skills` and the non-beta one through `$client->skills`. Java and Rust code chains method calls, so beta access reads `client.beta().skills()` and non-beta access reads `client.skills()`. In C# and Go the names are capitalized, giving `client.Beta.Skills` for beta and `client.Skills` for non-beta. These matter when moving Agent Skills code off the `skills-2025-10-02` header.